**Keeping an API key across bash and zsh sessions**

A sticky note holds the export command that Theo retypes whenever he opens a terminal to work on his garden-center product Q&A. He wants the `ant` CLI to find his Claude API key without that ritual.

The CLI reads the key from the `ANTHROPIC_API_KEY` environment variable, so the fix is to add the export to the shell's startup file and reload it. The file depends on the shell.

For zsh:

```bash
echo 'export ANTHROPIC_API_KEY=sk-ant-api03-...' >> ~/.zshrc
source ~/.zshrc
```

For bash:

```bash
echo 'export ANTHROPIC_API_KEY=sk-ant-api03-...' >> ~/.bashrc
source ~/.bashrc
```

The first line appends the export, and `source` applies it to the terminal that is already open. One consequence to remember: while the variable is set, it takes precedence over the CLI's active profile, so API requests use the key, and `ant` prints a note on stderr that says so.